An IT administrator at a large engineering company keeps a calendar of software changes so that new tools don't surprise the staff. He noticed an animation feature in Claude's release notes and wondered whether it would appear for employees on its own or only after he switched it on.

The feature is Claude Motion, which turns charts, text, shapes, and images into animations that Claude writes as code. According to Anthropic's Claude changelog, on Enterprise plans Claude Motion turns on by default on January 6 for eligible organizations that haven't chosen a setting. Two conditions apply: the organization must be eligible, and it must not have picked a setting yet. If his Enterprise organization is eligible and has left the setting untouched, January 6 belongs on his calendar. The default-on rule is stated for Enterprise plans, while general availability covers both Team and Enterprise.